**Lost the ID of a registered bucket**

Imagine that nobody wrote down the `estrg_` ID after registering an Amazon S3 bucket for customer-owned storage, part of the Enterprise Frontier Safeguards (EFS) beta. Registering the bucket again will not produce a replacement, since the Claude Admin API refuses a second registration of a bucket it already has on record. The way to recover the existing entry is to list the organization's External Storage (Anthropic's records of registered buckets) and look for that bucket there. The listing request is `GET /v1/organizations/external_storage`.